Cash-flow-snapshot, a skill in Anthropic's small-business plugin that forecasts cash over 30, 60 and 90 days, always delivers three outputs. The first is a chat summary, the second is an XLSX workbook, and the third is a forecast page rendered in the owner's preferred format. All three are marked "always" in the skill's instructions. The forecast page accompanies the chat summary and never replaces it.